**Q: Putting together a timeline for a talk on coding models. When did Claude Opus 4.5 come out, and what was the pitch?**

Anthropic launched Claude Opus 4.5 on November 24, 2025, and described it as its most intelligent model at that point, combining maximum capability with practical performance. Three kinds of work were named as its targets: complex specialized tasks, professional software engineering, and advanced agents. For your slide on what changed, the launch cited step-change improvements in vision, coding, and computer use. Price was part of the announcement as well, since Claude Opus 4.5 came in at a more accessible price point than previous Opus models. Date the "most intelligent" label on your timeline, because Claude Opus 4.6 received that description for complex agentic tasks and long-horizon work on February 5, 2026.